The **Analytics API** toggle sits on the API settings page in claude.ai (https://claude.ai/admin-settings/api-access, **API** under **Organization settings**), and it turns on the Analytics API for a Claude Enterprise organization. Only the primary owner can switch it on or create Analytics API keys. After turning it on, the owner goes to the **Keys** section, clicks **Create key**, enters a name, selects the `read:analytics` scope, and clicks **Create**. The displayed secret is then copied and stored in a secrets manager.